# Worked Example: Two Document Jobs, Two Patterns

Suppose a team has two jobs involving a set of documents and applies Anthropic's March 5, 2026 guidance on agent workflow patterns to both.

**Job one: getting data into a database.** The work is to extract data from the documents, validate it against a schema, and load it into a database. Anthropic lists this as an example of a sequential workflow, meaning tasks executed in a fixed order, and says the pattern works well when each step involves genuinely different work. The team does not build three stages immediately. Following Anthropic's tip, it first runs the pipeline as a single agent with the three steps written into the prompt, and it splits them into a multi-step workflow only if that agent can't handle the job reliably. Anthropic's other sequential examples are marketing copy that is generated and then translated into multiple languages, and content moderation that extracts content, classifies it, applies moderation rules, and routes it.

**Job two: analyzing the documents.** Here the team wants key themes, sentiment analysis, and factual verification. Anthropic cites this as a strong case for a parallel workflow, in which agents run simultaneously: the three analyses proceed at once and the insights are then combined. For complex tasks, Anthropic says, giving each consideration its own AI call often outperforms juggling everything in one call. The split also allows separation of concerns, so one engineer can own and optimize the sentiment agent while another works independently on verification.

The same parallel shape appears in Anthropic's remaining examples: automated evaluations, where each agent checks different quality metrics, and code review, where multiple agents examine different vulnerability categories.